**Our sessions work with Git repositories that many people can push to. Is there a reason to care about that when upgrading self-hosted Claude Managed Agents to 0.20.0?**

There is. Release 0.20.0 tells agents to follow the skills found in a repository's `.claude/skills` directory. A person who can commit to that directory can therefore supply skills that your agents are told to follow.

Before the maintenance window, go through the repositories that your sessions use and review who has the ability to commit to each one. This item applies only if you have sessions with Git repositories, and it's the same on Kubernetes and Docker Compose.